**Q: Alert just fired in Slack. Fastest way to get Claude Tag to take a first look?**

Reply in the thread where the alert landed and mention `@Claude`:

```text
@Claude investigate this alert: when it started, what changed around then, and what you'd look at first. Post findings here.
```

This gets you a first pass at diagnosis for that single alert. The prompt spells out what diagnosis means (start time, nearby changes and where to look first) and says where the result belongs. Claude Tag posts its progress and findings in that thread. The channel must have a Monitoring connection, such as Datadog, Sentry or PagerDuty, for Claude to read dashboards and alert state.